A crossword publisher keeps a local list of its puzzle-writing agents and applies each notification as it lands. One retired agent reappeared in the list as "archived" after it had already been removed.

Claude Managed Agents webhooks have no ordering guarantee. Events are not delivered in occurrence order, so `agent.deleted` can reach the endpoint before `agent.archived` for the same agent. Sessions behave the same way: `session.status_idled` may arrive before `session.outcome_evaluation_ended`, the event sent when an outcome grader finishes one iteration.

The handler should treat a webhook as a prompt to fetch the resource, then write the fetched state into the local list, whatever arrived earlier or later. Deletion is the special case. A `.deleted` event leaves no object to fetch and should be treated as final, so a late `agent.archived` must not bring the entry back.